# Troubleshooting Claude Code task hooks: ignored stops, idle teammates, missing `agent_id`

These entries cover the `TaskCreated` hook event (a task is being created) and the `TaskCompleted` hook event (a task is being marked as completed) in Claude Code.

**My `TaskCreated` hook returns `continue: false`, yet Claude carries on.**
That is expected. Claude Code disregards `continue: false` from this event, and Claude keeps working.

**My `TaskCompleted` hook returns `continue: false` and it works only sometimes.**
Check what triggered the event. It fires when an agent marks a task completed with the `TaskUpdate` tool, and also when an agent team teammate ends its turn with tasks still in progress. The following output takes effect only in the second case, and on a `TaskUpdate` call `continue: false` is ignored:

```json
{"continue": false, "stopReason": "..."}
```

**A teammate went idle although one of my hooks blocked.**
Look for a second `TaskCompleted` hook that returned `continue: false`. At the end of a teammate's turn that output wins over a block from another `TaskCompleted` hook: the teammate idles and the task is left in progress. The `stopReason` string is written to the teammate's transcript, so read it there.

**The hook input has no `agent_id`.**
For both task events, `agent_id` is the common input field that tells you which subagent or in-process teammate is creating or completing the task. First confirm the version, since it requires Claude Code v2.1.290 or later. A recent enough version does not guarantee the field, which may still be absent, so the hook has to cope without it.